**Q: I'm logging raw API bodies from Claude Code, and with retries there can be several request events. How do I know which request produced a given response?**

Join on `request_body_id`, which requires Claude Code v2.1.274 or later. With `OTEL_LOG_RAW_API_BODIES` set, Claude Code logs the OpenTelemetry event `claude_code.api_request_body` for request attempts, and `request_body_id` is a UUID identifying that attempt's request body.

The `claude_code.api_response_body` event for the attempt that succeeds carries the identical value. Take the `request_body_id` from a response event, find the request event with the same UUID, and you have the exact request behind that response.